**Limiting kernel exploits after a prompt injection**

Suppose a Claude Code or Agent SDK agent processes a file with embedded instructions (prompt injection) and ends up executing malicious code in its container. From there, the code could try to exploit the kernel. An operator can put an obstacle in its path: a userspace layer that has to be exploited before anything else and that leaves only limited access to the real kernel. Running the container under gVisor supplies that layer, which is why the attack surface becomes much smaller.